# Design note: staleness alerts for a Claude Enterprise Analytics API pipeline

**Goal.** Page someone when data is abnormally late, and stay quiet during ordinary lag.

**Why one threshold fails.** The Claude Enterprise Analytics API runs on two freshness models. Engagement and adoption endpoints (user activity, summaries, projects, skills, connectors) serve a snapshot per day, typically one day behind. Cost and usage data typically shows up within 4 hours of the usage, and a delay of up to 24 hours is possible.

**Engagement rules.**

- Before about 13:00–13:30 UTC, the newest day is usually 2 days before the current UTC date. This is normal and raises nothing.
- After that time yesterday is typically ready, but the time is not fixed. It varies by query and slips when an upstream data pipeline is late.
- The monitor measures staleness from the API itself. A request for an unavailable date returns a 400 error naming the latest available day, and the monitor logs that day for each query.
- A lag well past the typical one escalates, since it usually signals a pipeline failure on Anthropic's side. If it persists, the owner contacts support.

**Cost and usage rules.**

- The monitor reads `data_refreshed_at` from each response and marks later data as incomplete. Earlier data is not marked complete, because it might have gaps too.
- A changed value for a past period raises no alert. Values can be revised, and no fixed date closes a month.
- The `usage_report`, `cost_report`, `user_usage_report`, and `user_cost_report` endpoints are legacy and still supported. New integrations should use the Usage and Cost Analytics API.

**Out of scope.** Dates before January 1, 2026 have no data in this API and are excluded from gap checks.